Marta runs finance operations at a small startup. Her agent drafts forecasts, and she has been noting in a spreadsheet which report it touched. She would like that record to keep itself.

A PostToolUse hook in the Claude Agent SDK does this: it is a script that runs deterministically after a given tool completes. In the Claude Cookbook's Python chief of staff agent (published September 12, 2025), `report-tracker.py` is attached to the Write and Edit tools in `.claude/settings.local.json`. The Write entry looks like this, and the Edit entry differs only in its matcher:

```json
{
  "matcher": "Write",
  "hooks": [
    {
      "type": "command",
      "command": "$CLAUDE_PROJECT_DIR/.claude/hooks/report-tracker.py"
    }
  ]
}
```

Whenever the agent creates or changes a report in `chief_of_staff_agent/output_reports/`, the hook logs it in `chief_of_staff_agent/audit/report_history.json`. The example loads these hooks with `setting_sources=["project", "local"]`.